**Single-vendor review versus vendor comparison in `/vendor-review`**

The `/vendor-review` skill in Anthropic's Operations plugin (repository anthropics/knowledge-work-plugins) handles both a review of one vendor and a comparison of vendors. Its description lists comparing two vendors side-by-side alongside three other uses: reviewing a new proposal, choosing between renewing and replacing a contract, and preparing a total cost of ownership (TCO) breakdown with negotiation points ahead of procurement sign-off.

**What every review uses.** The Markdown output template opens with a heading that carries the vendor name, the date and the review type, which is New, Renewal or Comparison:

```markdown
## Vendor Review: [Vendor Name]
**Date:** [Date] | **Type:** [New / Renewal / Comparison]
```

Beneath that heading come a summary of two to three sentences giving the recommendation, then cost analysis, risk assessment, strengths, concerns, the recommendation and negotiation points. The skill's evaluation framework also names the performance measures to consider: SLA (service level agreement) compliance, how quickly support responds, uptime and reliability, the cadence of feature delivery, and customer satisfaction.

**What a comparison adds.** When vendors are being compared, the skill instructs Claude to produce a side-by-side matrix. It covers seven dimensions:

- pricing
- features
- integrations
- security
- support
- contract terms
- references

The skill's tips give the phrasing that gets this analysis: "Compare Vendor A vs Vendor B".